**Q: Not using the tool runner. Need per-token streaming plus tools in Python. Skeleton?**

That is the case the manual streaming loop for the Claude API is meant for. Each pass of a `while True` loop sends one request with `client.messages.stream()`, iterates the events, and fetches the accumulated message with `get_final_message()` while still inside the `with` block.

```python
while True:
    with client.messages.stream(
        model="claude-opus-5-6",
        max_tokens=64000,
        tools=tools,
        messages=messages,
    ) as stream:
        for event in stream:
            if event.type == "text":
                print(event.text, end="", flush=True)
        response = stream.get_final_message()
    # Add here: check response.stop_reason, then break or run tools and extend messages
```

Here `tools` holds your tool definitions and `messages` is the conversation history. This is only a skeleton, so add the stop checks before running it. The Python tool runner, `client.beta.messages.tool_runner(...)`, also supports streaming through `stream=True`.